**Adding a proxy on an SSH host without losing Claude Desktop's policy**

An administrator whose Linux SSH host has only a proxied route to the inference endpoint may write that host's first Claude Code managed settings just to name the proxy. By default, such settings displace the policy that Claude Desktop on third-party (3P) provides for its SSH remote sessions there. Keeping that policy takes `parentSettingsBehavior` set to `"merge"`, next to `HTTPS_PROXY` under `env`:

```json
{
  "parentSettingsBehavior": "merge",
  "env": {
    "HTTPS_PROXY": "http://proxy.example.com:8080"
  }
}
```

The SSH user's `~/.claude/settings.json` can hold the proxy variable instead. A project's settings are not a valid place for it.